# Comparing Tool Access in Claude Code Action

Claude Code Action (`anthropics/claude-code-action`) runs Claude on GitHub pull requests and issues. Bash commands, MCP server tools and other repositories each follow their own access rule.

| Capability | Starting behavior | How it changes |
|---|---|---|
| Bash in auto mode (the default) | A safety review decides any command that no allow rule covers, and it can block the command | Add an allow rule with `--allowedTools` |
| Bash with `--permission-mode acceptEdits` or `default` | Most commands are denied unless allowed | Add an allow rule with `--allowedTools` |
| MCP server tools | Two servers are configured automatically, but their tools still need explicit permission | Allow them via `claude_args` with `--allowedTools` |
| Reading public repositories | Possible only with suitable tools | Configure the action with tools to do so |
| Pushing to other repositories | Not possible | The token is sandboxed to the current repository |

The two Bash rows differ in what happens to a command that nobody allowed. Auto mode hands it to a safety review, while `acceptEdits` and `default` deny most such commands. Individual commands are allowed like this:

```yaml
claude_args: |
  --allowedTools "Bash(npm:*),Bash(git:*)"  # Allows npm and git commands without asking
```

MCP servers supply additional tools to Claude. The action sets up a GitHub MCP server for GitHub API operations and a file operations server for advanced file manipulation. Being configured does not make their tools usable until those tools are allowed.

The last row is a limit of the token: Claude's GitHub app token covers only the current repository, so the action cannot work across multiple repositories.